The GL Reconciler agent, published as a managed-agent template in Anthropic's anthropics/financial-services repository, reads counterparty and custodian statements as part of its work. Outsiders write those documents, and they may carry adversarial instructions. For that reason the template is split into tiers with different tools and connectors, structured so that a payload hidden in one of these statements cannot reach a shell, a write tool or a firm system.